**Q: I group local sessions by the user's email, but some records have none. Are those anonymous sessions?**

They aren't. In the Claude Compliance API, a local session's `user` object is the authenticated user at the time of the session, and it is always set. Group by `user.id`, a tagged ID prefixed `user_`. It is always populated, so attribution survives after the account is deleted or the user leaves the organizations your key may read.

`user.email_address` is null when the user's account has been deleted or the user is no longer a member of an organization the key may read. It is also always null on the messages endpoint, which does not resolve email addresses.